**Before splitting a structured, very long response over several requests**

A developer wants a long response that follows an output format and expects to continue it whenever it's cut off. Two things can upset that plan. Requests with an output format, like those with a strict tool, have fewer pause points and may stop without any token to resume from. When a token does arrive, using it isn't free, because what Claude already wrote in the turn is counted as input on every resuming request. Both limits apply to Resumable Messages, in beta on the Claude API with the `resumption-2026-10-08` header.